**What happens when a task runs apart from the chat**

Tomás maintains a game engine and wants a long audit of its shader code done away from his main Claude Code conversation, with only the conclusions coming back. Adding `context: fork` to the frontmatter of a skill (a `SKILL.md` file of instructions) does this. When the skill runs, four things happen in order:

1. Claude Code creates a new isolated context.
2. The subagent receives the skill content as its prompt.
3. The `agent` field determines the execution environment, meaning the model, tools and permissions.
4. On finishing, the subagent summarizes its results and returns them to the main conversation.

Since the subagent doesn't see what Tomás discussed earlier, the skill must state an explicit task. A forked skill containing only guidelines gives the subagent no actionable prompt, and it returns without meaningful output.